Status `400` in the Glean API means a malformed request, according to the API reference of the enterprise-search skill in Anthropic's claude-tag-plugins repository. Its examples are a bad cursor (the pagination token from a previous search response) and a missing required field. On real Glean the body of a `400` is usually empty or unstructured, whereas Glean-compatible backends may return `{"detail": "..."}`.